**Q: Am I right that I have to open the old model in Fusion myself before Claude for Manufacturing can adapt it?**

Yes. According to the plugin's reference file `adapt-prior-model.md`, Fusion has no file-only path, so the prior model (the existing model that a variant or quote line starts from) must be open in the desktop app. Claude is instructed to ask the user to open it. Opening the model from the hub by script is not verified on this connector, and the file says not to rely on it. The requirement is the same whether the caller is the `design-space-explore` skill or path B of `rfq-to-quote`.